# FAQ for Engineers Who Inherit a Claude Fable 5 Integration

**Do we have to move off Claude Fable 5 right now?**
No. Anthropic lists it as "Active (legacy)", so it is still available. Claude Fable 5.2 is now the current model in the Fable line, and Anthropic suggests that developers consider migrating to it.

**How long can we count on it?**
Claude Fable 5 was released on June 9, 2026, and it will not be retired before June 9, 2027. That date is the earliest possible retirement, not a scheduled shutdown.

**How recent is its knowledge?**
Both of its cutoffs fall in January 2026: the training data cutoff and the reliable knowledge cutoff. The second term marks the date through which a model's knowledge is at its most extensive and dependable. The June 2026 release date is not the cutoff, so Claude Fable 5's reliable knowledge ends several months before its launch.

**What do we do when a classifier refuses a request?**
A classifier refusal on Claude Fable 5 can be handled by retrying the request on another Claude model. The `fallbacks` parameter is the feature for that retry.

**A colleague mentioned Claude Mythos 5. Is it an upgrade?**
It has the same specifications and the same prices as Claude Fable 5. Anthropic offers it separately for defensive cybersecurity workflows, and only organizations verified through one of Anthropic's verification programs, the Cyber Verification Program being one example, can use it. For an unverified team, the migration target in the Fable line is Claude Fable 5.2.